Seven modules make up the TypeDoc index of Zoom's Rivet package for JavaScript. In alphabetical order the list opens with Accounts and Chatbot, continues through Meetings, Phone and Team Chat, and ends with Users and Video SDK. This list comes from the Rivet Reference Map in the Zoom plugin's rivet-sdk skill (GitHub repository anthropics/knowledge-work-plugins), which takes it from the module index of the package named `@zoom/rivet`.